The `anthropic-workspace-id` header identifies, on a Claude API response, the workspace that the request counted against. Its value is the ID of the workspace to which the caller's credential resolved, whether that credential was an API key or an access token. An organization that sets spend or rate limits per workspace can read it to match a request to its workspace.